The Discounted Cash Flow (DCF) process in `valuation-methodologies.md`, a reference of the initiating-coverage skill in Anthropic's financial-services repository, has eight steps:

1. Analyze historical financials.
2. Build revenue projections.
3. Project operating expenses.
4. Calculate unlevered free cash flow.
5. Determine terminal value.
6. Calculate the weighted average cost of capital (WACC).
7. Discount cash flows to present value.
8. Calculate enterprise value and equity value.